`skipApprovalsEnabled` in Claude Desktop on 3P (third-party mode, since version 20.3155.0) allows "Skip all approvals" mode, where Claude works in tasks without asking, but two other controls turn that mode off. One is the `disableBypassPermissionsMode` key, and the other is a ban on bypass mode in Claude Code's managed settings. To end the mode in tasks that are already open, an administrator writes the key as `false`.

```json
{
  "skipApprovalsEnabled": false
}
```